**Q: When an ELA lesson gets split into three levels, what changes between them and what stays put?**

Rule R6, "Invisible modifications," in the ELA reference of Anthropic's `k12-lesson-differentiation` skill keeps the same text, the same prompt and the same core task across tiers where pedagogically possible. Only the supports differ.

Three things can differ:
- scaffolds embedded in the student materials,
- optional supports the teacher provides during conferring,
- the depth of the extension or reflection prompt.

Four things should not differ:
- the text students read,
- the writing purpose or prompt,
- the structural challenge that the standard targets,
- the topic or context.

Below-, at- and above-level students therefore work on the same reading or writing assignment with different amounts of help.